**Where in the Claude Console do I edit which workspaces an existing OpenTelemetry destination covers? My filter is set to one workspace right now.**

Start by changing that filter. On the Console's OpenTelemetry settings page (https://platform.claude.com/settings/opentelemetry), the steps are:

1. Make sure the **Workspace** filter shows **All**.
2. Click the destination, which is the saved OTLP endpoint that receives Claude API spans.
3. Edit its **Workspaces** section, where the options are **All**, **Selected** and **All except**.
4. Click **Save**.

Changing a destination this way takes the admin role in the Claude Console organization. The developer role can view destinations.